**Decision Guide: Whether and Where to Begin Modernizing Legacy Code**

These questions follow the advice in Anthropic's Code Modernization Playbook.

**1. How much time goes to maintenance?**
If the share exceeds 40%, measured against new feature development, the playbook treats that as a clear indicator that modernization could dramatically improve productivity. The figure is a general rule of thumb.

**2. How hard is it to staff the legacy stack?**
Recruiting that takes months, combined with extensive training of new hires on obsolete languages, is another signal. Under those conditions, the playbook says, keeping the status quo often costs more than the modernization investment.

**3. Does the organization have tests?**
Testing and validation capabilities are what the playbook advises assessing first when beginning modernization.

- *Comprehensive unit tests or evaluation suites exist.* The team can validate that modernized code maintains functional equivalence with the legacy system, meaning that it behaves the same way.
- *No tests exist.* The team should identify critical modules and work with domain experts to build test suites using AI assistance before attempting migration. The playbook recommends a professional services partner for this. It says that Claude Code, an agentic coding tool, can accelerate test creation by analyzing existing code to understand expected behaviors and edge cases.

**4. Which system comes first?**
Teams might begin by refactoring non-critical modules or by migrating systems with fewer dependencies. This iterative approach lets them learn and refine their practices before tackling core business systems. According to the playbook, early successes build organizational support and supply concrete examples of value that justify larger investments.